Setting the `anthropic-workspace-id` header from Anthropic's command-line tool is the job of one flag, introduced on 2026-06-30 in `ant` CLI 1.13.0. The flag was added as a global one, so it is not tied to a single command. Its name mirrors the header without the `anthropic-` prefix:

```
--workspace-id
```